**`bedrock-2023-05-31`: header or body?**

*I've seen it as `anthropic_version` with an underscore and as `anthropic-version` with a hyphen. Is one of them a typo?*

Both spellings are correct, and the caller determines which applies. The string is the API version for Claude on Amazon Bedrock's `bedrock-runtime` endpoint.

A raw cURL call to the InvokeModel API carries it in the JSON body, with an underscore:

```json
{
  "anthropic_version": "bedrock-2023-05-31",
  "max_tokens": 1024,
  "messages": [{"role": "user", "content": "Hello, world"}]
}
```

The Anthropic Rust SDK sets it once on the client, as a hyphenated default header:

```rust
let client = bedrock::ClientBuilder::from_env()
    .region("us-west-2")
    .default_header("anthropic-version", "bedrock-2023-05-31")
    .build()?;
```

In Rust, that header is required for Claude models numbered 4.6 or lower, which don't support `2026-10-21` on Bedrock.